"The one thing every person with a chronic illness has in common is that they were once undiagnosed." Marshall Gould made that observation when describing why diagnosis is his company's larger goal, beyond day-to-day symptom tracking. Gould is co-founder and CEO of Juno, whose voice and text health agents run on Claude, and the remark is quoted in Anthropic's customer case study.